`deletion_protection = false` goes at the top level of an `anthropic_beta_claude_tag_slack_channel` Terraform resource, beside `settings` and never within it:

```hcl
resource "anthropic_beta_claude_tag_slack_channel" "incidents" {
  slack = {
    workspace_id = "T01ABCD2EFG"
    channel_id   = "C0123456789"
  }

  deletion_protection = false

  settings = {
    enabled = false
  }
}
```

Apply this change first. Deleting the resource block and applying again then removes the Slack channel from Claude Tag, irreversibly. The example also turns Claude off, which a removal usually requires; under a restricted compliance configuration, leave `enabled` as it is. The Claude Tag API is in beta and open only to Claude Enterprise organizations.